The "five ingredients of a Claude Cowork-shaped task" is a checklist by Austin Lau of Anthropic for deciding what to delegate to Claude Cowork. Its items are:

1. More than one thing goes in.
2. A file comes out.
3. You'll do it again.
4. You already know what good looks like.
5. The middle is the boring part.

A task does not need all five criteria, but Lau says a good candidate hits a few.